# Troubleshooting Claude Desktop on third-party (3P) on a Mac

## The app shows "Claude keeps crashing"

**When it happens:** A new version was installed on macOS while Claude Desktop was open.

**Fix:** Ask the user to click **Restart Claude**. **Reload** is the wrong button here. After the restart, the app reopens on the new version. The screen also suggests a reinstall and a **Disable Hardware Acceleration** step; try those only if the screen returns after the restart.

## The app opens, but chats, tasks, and Code sessions won't start

**Possible cause:** The app runs this work through a signed binary called the agent helper. Binary-authorization or EDR software with path-based deny rules, such as Santa or CrowdStrike Falcon, may block the helper from launching. In that case the app still opens normally and still reads the managed configuration.

**Fix:** Allow the helper by signing identity, not by path.

## One Code session failed to start, and later ones worked

**Possible cause:** A Code session can launch the helper from a copy at a path that stays constant across helper updates, which spares the user a new macOS screen capture approval after each update:

```
~/Library/Application Support/Claude-3p/claude-code-fixed/<a or b>/claude.app/Contents/MacOS/claude
```

When security software blocks that copy, a single Code session can fail. Claude Desktop then falls back to the helper's regular path in the `claude-code` folder until the user restarts the app.

**Fix:** Allow the copy promptly. If it is still blocked the next time Claude Desktop checks it, the app goes 90 days without using any copy, and allowing the folder during those days does not shorten the period.